A veterinary clinic software vendor has assigned a new hire a ticket: write a job that confirms Anthropic's recorded access events have not been removed or rewritten. The ticket lists no dependencies, and the first standup question is what to gather.

That job verifies the Access Transparency transparency log, a signed, append-only record of those events. It is in beta, available to eligible customers, and read through the Compliance API. Three things come first:

1. A Compliance Access Key carrying the `read:compliance_activities` scope, which is also what the Activity Feed uses.
2. The organization's UUID, copied from the Organization page of the Claude Console. It must not come from the API under verification.
3. Durable storage for the last verified checkpoint, the signed statement that commits to every entry so far. Keeping it lets later runs show that the log has stayed consistent since watching began.